On a network that blocks `downloads.claude.ai`, administrators have an extra step before members copy their data from Claude for Government Web, the web app. The reason is that Claude Desktop must download a component for that import to run. The remedy is to roll out Claude Desktop with the offline installer, which the Windows fleet checklist covers under **Installer and packaging**.